A newly released model that suits the work better than the present default gets its own file, `models/<slug>.md`, laid out like one of the cards already in that folder. Cardinal rule #0 (the rule setting the default video model) and the decision tree that routes requests to documents are edited only if the newcomer takes over as the universal default. This is the upkeep procedure written into SKILL.md of the QuickDesign CLI skill for Claude.